**Looking up one Claude Tag channel by its Slack identifiers**

A caller who knows a channel's Slack identifiers can check whether that channel is set up for Claude Tag without paging through a list. An empty `data` means it is not set up; otherwise `data` contains that one channel. Neither `limit` nor `page` has any effect in this kind of request. In Anthropic's beta Organization API, the lookup is made by also sending `slack_channel_id` to List Slack Channels:

```
GET /v1/organizations/claude_tag/slack_channels
```